While cooking dinner, Priyanka talked through a week of lesson plans with Claude out loud. The next morning she opened her chat history, saw the conversation written out, and wondered what had become of the sound of her voice.

With Claude voice mode and dictation, Anthropic doesn't keep the audio by default. Her speech was converted to text, the recording was deleted, and the text was saved in her chat history. Her privacy settings apply to that text just as they do to the rest of her chats, so if she has chosen not to share her chats to improve Claude, that choice holds for the lesson plans too. Audio is kept only if she chooses to share voice recordings with Anthropic, an option that is off unless turned on and currently exists only in Claude for iOS and Android.